A copied command targets a namespace that means nothing to the cluster at a cargo bike courier firm. The developer is renewing the certificate for Claude's link to the dispatch board, and the deployment was set up under the name `courier-gateway`.

The renewal commands for your own server certificate on a Claude Enterprise MCP tunnel carry built-in assumptions, unless a step says otherwise. On Helm, they use `values.yaml` and the name `mcp-tunnel`. On Docker Compose, they run in the install's deployment directory.

An install that has another install name changes the first assumption. Its name goes in place of `mcp-tunnel` in each of its steps and commands, so `kubectl -n mcp-tunnel` becomes `kubectl -n courier-gateway`. The substitution also holds for steps on linked documentation pages that the renewal sends you to.